**Is one compaction per API call a safe assumption?**

*Q: My handler for the Claude Messages API assumes each call compacts zero times or once. We're about to add web search. Does that break anything?*

It might. With server tools such as web search, threshold compaction (beta, the `compact_20260112` edit) checks its trigger at the start of each sampling iteration, not only once per request. A single call can therefore be compacted several times. Whether that happens depends on the trigger threshold you configured and on the amount of output generated during the request.

Revisit any logic that hard-codes a single compaction. For cost tracking, sum across all entries of `usage.iterations`, because each compaction is an additional billed sampling step that the top-level `input_tokens` and `output_tokens` leave out.